**`actor.email_address`, `course_title`, `badge_issued_at`: nullable fields**

`actor.email_address`, `course_title` and `badge_issued_at` can each be `null` on a Claude Academy enrollment from the Admin API. The email field is `null` if the member has no verified email address. The title, which is in English, is `null` if the course isn't offered to your organization. The badge time is `null` if the member doesn't have the course's badge. One more field allows `null`: `status.completed_at`, when the completion date isn't known.